**Q: `start.sh` versus `on-work.sh` in the claude-quickstarts OpenShell demo: who does what?**

Both run on the host. `start.sh` checks that the NVIDIA OpenShell gateway (the local service that creates sandboxes) answers, builds the image, and execs the poller with the environment ID from `claude-lock.json` and the environment key from `.env`:

```sh
ant beta:worker poll --on-work on-work.sh
```

`on-work.sh` runs once for each work item the poller claims. It takes the session token out of the item's `secret`, creates or restarts that session's sandbox, and pipes the token to `ant beta:worker run` inside it. When the worker exits, the script stops the sandbox. Items that carry no token are refused.